**Q: Am I right that the Zoom Video SDK for Web has two different pairs of calls for watching another person's screen share?**

You are. The API reference in the partner-built Zoom plugin lists both pairs on Stream, the media object returned by `getMediaStream()` after joining. The first pair is `startShareView(canvas, userId)`, which views a user's share and takes a canvas, and `stopShareView()`, which stops viewing; these return an `ExecutedResult`. The second pair is `attachShareView(userId, element?)` and `detachShareView(userId, element?)`, and both return `Promise<VideoPlayer>`. Watch the argument order: `startShareView` puts the canvas first, while the attach and detach calls put `userId` first.

```typescript
stream.startShareView(canvas, userId);
stream.stopShareView();

const player = await stream.attachShareView(userId);
await stream.detachShareView(userId);
```